Which type a variable needs for a list result in the Anthropic Go SDK (anthropic-sdk-go) depends on the resource being listed. Code that lists a workspace's rate limits, a workspace's service accounts or the organization's rate limits receives a pointer to `pagination.PageCursor[...]`. Code that lists workspaces, or the members of a workspace, receives a pointer to `pagination.Page[...]` instead.

```go
var wsLimits *pagination.PageCursor[anthropic.WorkspaceRateLimit]            // Workspaces.RateLimits.List
var accounts *pagination.PageCursor[anthropic.ServiceAccountWorkspaceMember] // Workspaces.ServiceAccounts.List
var orgLimits *pagination.PageCursor[anthropic.OrganizationRateLimit]        // RateLimits.List
var workspaces *pagination.Page[anthropic.Workspace]                         // Workspaces.List
var members *pagination.Page[anthropic.WorkspaceMember]                      // Workspaces.Members.List
```

Every method named in the comments sits under `client.Organization`.